**What a successful archive or delete does to an open workflow run**

Archive and delete have different side effects when they succeed on a Claude Managed Agents (beta) session that has an open workflow run. A successful archive ends the run. A successful delete leaves no `workflow_run` event reporting that the session's runs ended. Success isn't guaranteed in either case, because each call might return a 400 error, even on an `idle` session. Ending the runs beforehand avoids all of these outcomes: send a `user.message` asking the agent to stop them, or wait for them to end.